**Measuring response time from a lapse**

*I want a metric: hours from an attestation lapsing until somebody saves it again. Subtract the two `created_at` values, done?*

That subtraction can understate the gap. In the Compliance API's Activity Feed, `created_at` on an `org_security_control_attestation_updated` activity depends on who made the change. For a person's change on the Security posture page, it is the time of the change itself, so the second timestamp in your metric is the real time of the save. For an automatic change such as `lapsed`, it is the time at which the change was recorded, and that can be later than the change that caused it. Describe your metric as time since the lapse was recorded.